**Q: I keep seeing "Meeting Memory by Grain" mentioned alongside Claude. What is it, exactly?**

Meeting Memory by Grain is a plugin listed in the Claude marketplace, at claude.com/marketplace/plugins/meeting-memory-by-grain. Its raw material is Grain meeting recordings. According to its listing, the plugin turns those recordings into five kinds of output: answers, follow-ups, prep, patterns and shareable work product. The listing page carries an "Add to Claude" link, and under the heading "What's included" it names the individual components that make up the plugin, such as prep-me for meeting preparation and what-did-we-say for answers backed by cited evidence.